Sessions in the redesigned Claude Code desktop app, released on April 14, 2026, archive themselves under a specific condition: the session's pull request (PR) merges or closes. Either outcome triggers the archiving. The app's sidebar lists active and recent sessions, and this automatic archiving keeps it focused on the work that is still live.